Making BioRender's scientific templates available to a whole team in Claude is a task for the Organization Owner on a Team or Enterprise plan. The place to do it is the Connectors page under Organization settings. There, the Add button opens the full set of available connectors, from which the Owner picks out and adds the BioRender connector for the team. Each user still authenticates with their own BioRender credentials.